**Is one self-check sentence safe to share across every Claude model?**

*Experienced prompt writer here. Our shared template is used with several Claude models for SQL and math tasks. Can I end it with a verification line everywhere?*

Not on Claude Opus 5, where such a line should come out. On the others, an appended instruction like this one catches errors reliably, and it helps most with coding and math:

```text
Before you finish, verify your answer against [test criteria].
```

Fill the bracket with your own criteria, such as the row counts that a query should return. Claude Opus 5 already verifies its work well without being told. Asking anyway can lead to over-verification, meaning extra checking that costs tokens and adds latency. Make the line conditional in your template and drop it for Claude Opus 5 requests.